**Converting a tool's input schema from v1 to v2**

To carry a tool's input schema from v1 to v2 of the MCP (Model Context Protocol) TypeScript SDK, three things change, according to the SDK v2 guide in Anthropic's mcp-builder skill. The bare object of fields gets wrapped in an object schema, the import line changes, and the dependency moves from `zod ^3` to `zod ^4.2.0`.

| | v1 | v2 |
|---|---|---|
| Import | `import { z } from "zod"` | `import * as z from "zod/v4"` |
| Schema | `inputSchema: { q: z.string() }` | `inputSchema: z.object({ q: z.string() })` |

The left-hand schema is the v1 raw shape, and the right-hand one is the v2 form built with `z.object`.